**A sign-in older than the gateway's group setting**

Timing can explain spend that is missing from a group's total in the Claude apps gateway. Consider a developer whose session began before the admin added `billing_group_tag` to the `admin:` block of `gateway.yaml`. When that developer's `spend.metered` events, the audit records of metered requests, lack both `billing_group` and `billing_group_ignored`, they need a fresh sign-in to pick up the change. Sign-ins also renew within `session.ttl_hours`, but the direct fix is the Claude Code command `/login`. Per-group logging requires v2.1.327 or later on gateway and client.